# Memory store events in Claude Managed Agents webhooks

A memory store is the Claude Managed Agents resource that holds memories and their memory versions. Webhooks, which are in beta on the Claude API and Claude Platform on AWS (beta header `managed-agents-2026-04-01`), report the lifecycle of the store through three event types.

| Event | When it fires |
| --- | --- |
| `memory_store.created` | You create a store, or an Anthropic-operated process clones one of your existing stores. |
| `memory_store.archived` | A store is archived. Archiving it again emits nothing. |
| `memory_store.deleted` | A store is deleted, including one that was already archived. |

## Events stop at the store level

Individual memories and memory versions have no webhook events. This holds during deletion too. Removing a store cascades to all of its memories and versions, and the only signal is one `memory_store.deleted` event. Nothing remains to fetch afterward, so that event is final.

## Arrival order can differ from real order

Webhook events aren't guaranteed to arrive in the order they occurred. A store that is archived and then deleted can produce a `memory_store.deleted` delivery ahead of `memory_store.archived`. A handler that sets its local record to whatever arrived last would mark a deleted store as archived. State should come from the resource you fetch rather than from the sequence of deliveries.

## Subscriptions cover future events only

An event goes only to endpoints that are subscribed to its type at the moment it is emitted. If no endpoint listens for `memory_store.created` when a store is created, that event is never delivered, and adding the subscription afterward doesn't backfill it. An application that tracks stores should subscribe to these types before it needs them.